**Is it safe to review only outright scan failures?**

Narrowing a Claude Enterprise plugin review to clear failures leaves holes. A failed scan that someone allowed in claude.ai can appear in the Plugins API as a mere warning. A scan that ended in an error carries no assessment at all; where a compliance configuration prevented it, its `null` `reason` remains, and the plugin is flagged on every run while that configuration lasts. The full set of tests is therefore `content_scan.assessment` in `warn`, `fail` or `unknown`, plus `content_scan.status` equal to `errored`. Drop `warn` only if every allowed failure is acceptable.